**Our router lowers `reasoning_effort` for easy questions and raises it for hard ones. Will that logic carry over to Claude?**

It won't. Claude's OpenAI SDK compatibility layer ignores `reasoning_effort`, so every value your router picks has the same result: none. Thinking on this route depends on the model instead. Claude 5 and later models and Claude Mythos Preview have it on by default, and you omit the `thinking` field for them. Other models, such as Claude Sonnet 4.6, take `thinking` set to `{"type": "enabled", "budget_tokens": N}`, sent as an extra request body field.

Don't swap in `{"type": "adaptive"}` as a replacement for `reasoning_effort`. The compatibility layer answers that `thinking` value with a 400 error.